**Q: Hey, quick one from the DevOps side. We spin up short-lived test environments a lot. Does TestChimp MCP give Claude anything for environments or config, or is it strictly about test cases?**

It goes beyond test cases. TestChimp MCP, the Claude marketplace listing for the TestChimp QA platform, has several tools for environments and configuration. Two are named for ephemeral (short-lived) environments: `get-ephemeral-environment-status` and `destroy-ephemeral-environment`. The others are `get-eaas-config`, `get-branch-specific-endpoint-config`, `get-git-folder-mapping` and `get-bunnyshell-workflow-job-logs`. Of these six, five begin with "get" and one begins with "destroy". The listing shows the tool names without describing their inputs or outputs.